**Showing replies and a "thinking" indicator from a Managed Agents session**

Suppose a chat interface built on Claude Managed Agents needs to display the agent's words and also show an indicator while the agent reasons. The words come from the event type `agent.message`. The indicator can be driven by a second type, which reports progress without including any of the reasoning itself; that type is `agent.thinking`. Code that tries to pull the content of the thinking out of that event will not find it there.